**Q: I'm about to run the cold-start interview for the regulatory-legal plugin. Does it save anything about my feeds, and what does that look like?**

Yes. The `/regulatory-legal:cold-start-interview` skill, in Anthropic's claude-for-legal GitHub repository, adds a block titled "Feed configuration" to the plugin's config. The block is a template covering six things: free feeds, paid feeds, manual entry, comment tracking, the default owner for comment decisions, and how often feeds are checked. Comment tracking is either Enabled or Disabled, and the cadence is either daily or weekly. The last three lines of the template are:

```markdown
**Comment tracking:** [Enabled / Disabled]
**Default comment decision owner:** [name]
**Check cadence:** [daily / weekly]
```